A 500-token answer from Claude Opus 5.5 costs $0.01, and the 2,000-token prompt behind it costs $0.008, given rates of $4 per million input tokens and $20 per million output tokens in USD. If the model reasons for 3,000 tokens before answering, the Claude API charges another $0.06, six times the price of the answer. That reasoning is thinking, billed as output. On the following turn the same 3,000 tokens, the prompt, and the answer are all counted as input.